Marisol runs a landscaping company and has to hire a crew lead before spring. Her last ad was a stiff list of duties, and she wants something that appeals to capable people who know their own strengths. Anthropic's Small Business plugin, published in the GitHub repository anthropics/knowledge-work-plugins, has a skill for this called job-post-builder. The skill includes a reference file, the Job Post Structure Guide (`small-business/skills/job-post-builder/reference/job-post-structure.md`), which tells Claude to use its structure for every job post. The guide states its goal directly: a posting that attracts strong, self-aware candidates, "not one that checks an HR box." To reach that goal it sets out a recommended order of sections, plus writing principles on inclusive language, length and tone.